**My job sometimes finishes moments after I send the "running" result. Can I just append another `user` message with the outcome?**

That won't separate the two results. The Claude Messages API merges consecutive `user` messages, so a second one ends up as part of the first. With async tools, where a call is first answered with `status: "running"` and its output follows in a later `tool_result`, any two results for one call need a response from Claude between them.

When the outcome becomes ready while a request is in flight, store it until the response to that request comes back. Then put it in the message that follows that response. The resulting order is your running result, a response from Claude, and then the late result.